The Calendar Planning Process in the campaign-plan skill of Anthropic's marketing plugin has six steps. Step one starts with milestones: campaign launch, event dates, product releases and seasonal moments. Step two works backward from what must be live, when, and the production lead time. Step three maps content to the funnel stages of awareness, consideration and conversion. Step four batches related pieces into weekly or bi-weekly themes. Step five balances channels so that no single one is over-indexed. Step six builds in flexibility.